A cash tie-out confirms that the cash flow statement's ending cash equals the balance sheet's cash for every period. Four more tests accompany it: operating, investing and financing flows (CFO + CFI + CFF) sum to the change in cash; D&A agrees with the income statement; capital expenditure agrees with the PP&E rollforward; and working capital signs follow movements in receivables (AR), payables (AP) and inventory. Anthropic's `audit-xls` skill, in the earnings-reviewer plugin of anthropics/financial-services, runs these only when auditing at model scope.